**Q: If our organization builds its own tier in Claude for government, can a sister organization in our tenant use it too? And how many people fit on it?**

No, a sister organization can't use it. A seat tier that your organization creates is called a self-managed tier, and only the organization that created it can use it. (A seat tier sets which Claude models a user may access and how much the user may spend in a given period.)

As for capacity, a self-managed tier has no seat limit unless one is set. With no limit in place, the tier does not cap the number of people on it.